**The token cap applies independently of the edge cap**

The visual-token cap in the Claude API can force a resize by itself, even if width and height are both shorter than the long-edge limit. Visual tokens equal `ceil(width / 28) * ceil(height / 28)`. On the standard tier (all models except Claude 4.7 and later), a 1075x1520 scan costs 2145 tokens against an allowance of 1568, so it is downscaled to 924x1307, which costs 1551. Its 1520 px long side was never over the 1568 px edge limit.